**People keep saying "the sandbox" and "the service" when they discuss hosting Claude Managed Agents. Aren't those the same thing?**

They are separate parts, and they are the two parts of Claude Managed Agents that you can host.

Sandboxes are where an agent's tools run commands and work on files. A sandbox can be a container, a VM, or another kind of isolated workspace.

The service is made up of the API, the agent loop, and the storage that holds agents, sessions, and session history.

A quick test: a command that an agent's tool runs executes in a sandbox, while the record of the session is kept by the service. The self-hosted sandboxes option moves only the first part to you, and self-hosted Managed Agents moves both.